The Claude Compliance API's "Delete Code Artifact" endpoint permanently deletes a Code Artifact and all its versions, and the deletion cannot be undone:

```
DELETE /v1/compliance/apps/code/artifacts/{artifact_id}
```

When this request returns a 200 response, the status says two things: the deletion is initiated, and the Artifact is claimed. It does not say that the content is already gone, since content removal completes asynchronously.